Claude's Files API is the recommended route for images that an application uses repeatedly. One upload returns a `file_id`, an identifier that subsequent messages cite in place of the image data. This avoids base64 encoding overhead and removes the need to resend the encoded picture. The recommendation has an exception: Amazon Bedrock and Claude Models on Google Cloud (Google managed) support only base64-encoded image sources, so a `file_id` cannot be used there.